**Requirements changed halfway through a task Claude Tag is running. I normally scrap it and start a clean thread. Is that the right move here?**

Redirect Claude in the existing Slack thread instead. When you change direction inside the same thread, Claude Tag keeps everything that session has already learned, whereas a new thread would begin a second session with no knowledge of the first. A redirect can look like this:

```text
Change of plan: target the staging config instead, and post the diff here before applying anything.
```

The second half of that message adds a review step. Because you ask for the diff first, you and the rest of the channel can look over the change before Claude applies it.